**New to Claude: where do I learn to build a help chatbot?**

*This is my first AI project. I want a chat assistant on our help site that takes context into account when it answers customers. What should I read?*

Look for Anthropic's "Customer support agent" guide, one of the production use case guides for Claude Platform. Its subject is building intelligent, context-aware chatbots with Claude to enhance customer support interactions, which is what you have in mind. One naming detail may save you a wrong turn: Anthropic also has a ticket routing guide that involves customer support, but that one deals with classifying and routing tickets. For a chatbot that converses with your customers, use the customer support agent guide.